`ap-processor` is the skill in Anthropic's Small Business plugin that receives vendor paperwork from the inbox-manager skill. Inbox-manager hands it any vendor bill, invoice, statement, or receipt over the owner's threshold. Once it has the item, `ap-processor` extracts the line items, codes them, stages the entry, and proposes a payment run. That payment run is only a proposal and needs separate approval.